Claude for Excel, PowerPoint, Word, and Outlook enforce sensitivity label blocking according to the Claude account in use. The Microsoft Purview labels that an organization blocks apply to members who are signed in to the add-in with an account in that Claude organization. Add-ins that run through a third-party platform, such as Amazon Bedrock or a gateway, have their own settings. Sensitivity label blocking is in beta for Enterprise plans.